A browser-extension builder generates web scrapers, and each scraper either returns the expected fields or visibly fails a check. To be safe, its developer runs every job on the Claude API at the `high` effort setting, paying the top rate for jobs that may not need it.

Re-running failures at higher effort suits a workload whose failures can be detected. Each task first runs at a lower effort level, the check sorts passes from failures, and only the failures are sent again at higher effort. In Anthropic's tests this cost about 40% less than running everything at `high`, with the same pass rate or a slightly better one and no quality cost.

The price is paid in time rather than quality: tasks that fail need a second attempt, so those scrapers arrive later than the ones that pass first time.